**Bright Data plugin: prompts for the scraper builder and MCP suite**

The Bright Data plugin for Claude Code starts its scraper builder and its MCP suite from natural-language prompts. "Build me a scraper for product listings on this site" launches the guided scraper builder. "Use Bright Data MCP to search and scrape results about renewable energy" orchestrates the full suite of 60+ MCP tools for complex data collection workflows. Both are example prompts from the plugin's Claude marketplace listing.